Postman's model evaluation, as described in Anthropic's case study, compared multiple model providers by measuring output quality on development and coding tasks. Postman found that Claude consistently delivered the best results, particularly for code generation, and it selected Claude Opus 4.6 as the default model in its Agent Mode assistant. The team also found that Claude's single-shot performance stood out: developers preferred a model that delivered complete, usable outputs over one that repeatedly asked for confirmation.